**Briefing: Claude in research at Bristol Myers Squibb**

*The company.* Bristol Myers Squibb (BMS) ranks among the world's largest pharmaceutical companies. Its scientific archive, built over decades, includes research, clinical, manufacturing and commercial data. According to Anthropic's case study "Speeding up new medicine discovery," BMS wanted to free the data and expertise locked in disconnected systems by linking its people, systems and institutional knowledge along the whole value chain, from early drug discovery to manufacturing quality and commercial operations.

*Why Anthropic's models.* The company's use of Claude dates to 2023. Large context windows and high-quality reasoning were its reasons for selecting Anthropic's models at that time.

*External data.* BMS subscribes to 30 to 40 external databases of medical records and claims, and the case study reports that Claude worked across them. A real-world data question that once took up to two months could be answered in five minutes or less. The case study's results list summarizes this as "~2 mo → ~5 min" for the time to answer a real-world evidence question.

*Lab notebooks and past studies.* Scientists used Claude to connect lab notebooks and past studies. This let them look for drug discovery opportunities and pursue investigations faster, over a broader span of data.

*Under exploration.* BMS teams were already looking at how Claude Science, which the case study describes as newly announced by Anthropic, could help the company move faster across early-stage discovery. The case study presents this as exploration and reports no result for it.